**Node alias versus agent ID as an entry's parent**

A node alias, used as the `parentID` of a SPIRE registration entry, lets that entry match workloads on every node of a Kubernetes cluster. This suits Claude API workloads registered cluster-wide. By contrast, `spiffe://prod.example.com/spire/agent/k8s_psat/prod-cluster/NODE_UID` is the auto-generated agent ID of one node. Its last segment is that node's UID, read with:

```bash
kubectl get node <node-name> -o jsonpath='{.metadata.uid}'
```

The SPIRE Kubernetes quickstart takes the node alias approach.